An agent's `name` doubles as a decision aid in Claude Managed Agents, where an agent is a persisted, versioned object holding a model, system prompt, tools, MCP servers and skills. Before changing a configuration, a developer asks whether the result would still be given that `name`. A yes means it is conceptually the same agent with tweaked behavior, such as a better prompt or an extra tool, and `POST /v1/agents/{id}` updates it. A no signals a different persona or purpose, which belongs in a new agent created with `POST /v1/agents`.